Finding which items are out of stock or running low in Anthropic's StockPilot workshop means keeping the rows with the latest date in `/mnt/user/data/stock_levels.csv` and joining them with `/mnt/user/data/products.csv`. For purchase orders that are still open, the file to read is `/mnt/user/sinks/purchase_orders.jsonl`. These file assignments belong to the weekly-report skill in the anthropics/cwc-workshops repository.